The team behind a freight-tracking dashboard is choosing how dispatchers will log in on launch day. One engineer proposes making people's Claude accounts the only way in, wiring it once and never revisiting it. The relevant feature is Claude Platform OAuth, and it is in beta, which bears directly on that plan.

Three things can change while the beta lasts: endpoints, parameters, and behavior. Anthropic also warns that the service might not be suitable for production use. An integration written against today's endpoints and parameters may therefore need edits later, so "wire it once" is not a safe assumption. The team should weigh that warning before dispatchers depend on it, and budget time for updates. The Claude sign-in button is in any case meant to sit next to an application's other sign-in options.